**`latest_version_id` and List Plugin Versions**

A Plugin in Anthropic's Plugins API has a `latest_version_id` field that refers to one of its versions. In a response from List Plugin Versions (`GET /v1/organizations/plugins/{plugin_id}/versions`), that version is the first item of the first page. The statement applies to the first page only, not to pages fetched later with a `page` token. The Plugins API serves Claude Enterprise organizations only, excluding those with HIPAA readiness enabled.